**I've checked the URL three times, the connector is definitely blocked, and `DELETE /v1/organizations/connector_request_blocks/...` still comes back 404 like the route isn't there. What am I missing?**

Look at your beta header first. The Claude API's Delete Connector Request Block endpoint is in beta, and every request to it has to include this header:

```
anthropic-beta: ce-connectors-2026-09-16
```

Leave it out and the response is `404`, exactly what you would see if the endpoint did not exist. The same status also comes back when a connector has no block to remove, so the two cases are easy to confuse. The endpoint is part of the Connectors API, which only Claude Enterprise organizations can use.